Obtaining a ticket session join token in Zoom Events means calling an endpoint that looks the token up by Event ID and Session ID. The permission for that call is a read scope whose resource is `session_token`. According to the Granular OAuth Scopes reference of the Zoom plugin, a partner-built Claude plugin in the anthropics/knowledge-work-plugins repository, the full strings are `zoom_events:read:session_token` and, with the admin suffix, `zoom_events:read:session_token:admin`.